Leila, a wedding photographer, tells couples that AI stays behind the scenes in her business. Lately she suspects this describes her intentions better than her habits, and she worries that a rushed week could change what she delivers without her noticing.

An exercise in the Claude Academy course "AI Fluency for Creative Work" fits her worry. It is called "Where Your Practice Actually Sits" and belongs to Lesson 7, "AI roles as Delegation outcomes." It has two steps. First, the learner maps where AI actually shows up in their practice. Then the learner rehearses how a boundary could quietly be crossed. The lesson offers five roles for such a map (No AI, Consultant, Tool Builder, Co-Creator and Medium) and one dividing line, which is whether AI-generated material appears in the final work the audience encounters. For Leila, that final work is the set of photographs a couple receives.